**Q: I'm new to this. How do I get Claude usage or cost data into a file I can open in a spreadsheet?**

Export it to CSV. Responses from the Usage & Cost Admin API are nested: pages contain time buckets, and buckets contain results. The Claude Cookbook's Python approach flattens them by looping over all pages, then every bucket, then every result, and appending one dict per result to a list called `rows`. It writes the file only when `rows` has entries, since the column names come from the first row:

```python
import csv

if rows:
    with open(output_file, "w", newline="") as csvfile:
        writer = csv.DictWriter(csvfile, fieldnames=rows[0].keys())
        writer.writeheader()
        writer.writerows(rows)
```

If `rows` is empty, widen the date range or check whether you have any recent API usage.